**We already prepared workers for memory stores when we used self-hosted sandboxes with the hosted service. Is there a different procedure now that the whole Claude Managed Agents server is ours?**

The preparation is the same. On a self-hosted server, your workers are what sync memory stores, and you prepare them just as you would for memory stores in self-hosted sandboxes. You can point those existing workers at your server after reconfiguring them.

The stores themselves don't come along, though. A self-hosted server has its own database and starts empty, with no import from the hosted service. Create the memory stores again on your server and update their IDs in your client.